Working between two browser tabs, a hospital IT analyst copies an address from the token server's settings and pastes it into Claude's admin form. The clipboard held far more text than she intended, and a length warning appears under the field.

On Claude Tag's **Federated agent access** page, the **Connect an authorization server** dialog shows "The address is too long. Issuer URLs have at most 256 characters." The **Issuer URL** field accepts at most 256 characters, and the **Token endpoint** field has the same limit.

She should check that **Issuer URL** holds only the issuer identifier and not a longer value pasted by mistake. A correct entry looks like this:

```
https://auth.example.com
```

The value must also be an HTTPS URL on the same host as the token endpoint. Alternatively, the field can stay empty, which makes the token endpoint the token's audience.